**`strict: true` on a marketplace plugin entry**

`strict: true` is the default for a plugin entry in a Claude Code `marketplace.json`. When the fetched plugin has its own `plugin.json`, that file is the authority, and Claude Code appends the entry's component fields to it. The component fields are `commands`, `agents`, `skills`, `hooks`, `outputStyles`, and `themes`. One of them is handled differently: for `hooks`, the entry's matchers replace the manifest's matchers per event instead of being appended.